# Troubleshooting MCP roots (protocol version 2026-07-28)

In the Model Context Protocol (MCP), a `Root` is a root directory or file that a server can operate on. The client supplies roots when the server sends a `roots/list` request. Roots are deprecated as of version 2026-07-28.

## The `uri` is a bare path or a web address

**Cause:** A value such as `/home/user/projects/myproject` or an `https://` link breaks the scheme rule. A root's `uri` must start with `file://` for now.

**Fix:** Send `file:///home/user/projects/myproject`. Other URI schemes may be allowed in future protocol versions, but version 2026-07-28 accepts only this one.

## A root arrives without a label

**Cause:** Only `uri` is required on a `Root`. The `name` and `_meta` fields are optional, so an unnamed root is valid.

**Fix:** Make the server tolerate a missing `name`. A client that wants a human-readable identifier, for display or for referencing the root elsewhere in the application, can add one.

## The client returns a lone `Root` object

**Cause:** The answer to `roots/list` is a `ListRootsResult`, which wraps the `Root` objects in a `roots` array.

**Fix:** Use the array even for a single directory, and add entries for more:

```json
{
  "roots": [
    {
      "uri": "file:///home/user/projects/myproject",
      "name": "My Project"
    }
  ]
}
```

## The roots types are marked deprecated

**Cause:** `ListRootsRequest`, `ListRootsResult` and `Root` were all deprecated as of protocol version 2026-07-28 under SEP-2577.

**What it means:** The three types haven't been removed. They remain in the specification for at least twelve months, and the deprecated features registry is the place to follow their status.